Six standards underlie Claude Platform OAuth (beta):

- OAuth 2.0 (RFC 6749): the authorization code flow, the token endpoint, and error responses
- PKCE (RFC 7636): required with `S256` on every authorization request
- Pushed authorization requests (RFC 9126): required for Linked billing
- Authorization server issuer identification (RFC 9207): the `iss` parameter on every redirect to your app
- Token revocation (RFC 7009): the revocation endpoint
- JWT client authentication (RFC 7523): the PAR, token, and revocation endpoints